**New Look** is a setting for the Claude Code VS Code extension that concerns the design of the chat panel, the area where you talk with Claude. As of v2.1.339, first-time installs in desktop VS Code have a default design. If your chat panel looks different from that default, turning on **New Look** gives you that design.